The `/legal-clinic:client-intake` skill, in the legal-clinic plugin of Anthropic's anthropics/claude-for-legal repository, tells Claude to record every cross-practice-area issue in the case summary. A cross-practice-area issue is one that falls outside the area the intake was routed to, such as an immigration concern raised in a housing intake. The student should see each one. The clinic may handle the issue, refer it, or do both, and the skill leaves that decision to the professor.